**Which plugin access applies when groups disagree**

Consider a Claude Enterprise member in two role-based access control groups: one holds `available` for an organization-owned plugin and the other holds `auto_install`. The member gets `auto_install`, because the most permissive value wins. From the top, the order runs `required`, `auto_install`, `available`, then `not_available`. A colleague whose groups hold nothing for that plugin falls back to the organization-wide value. Deleting a group strips its entries from all plugins. In the Plugins API, these entries, limited to one per group on each plugin, are group installation settings.